Aiko operates the login service at a university, and Model Context Protocol (MCP) clients have started requesting access through it. She wants a rule from MCP that says exactly when her service must hand out long-lived renewal credentials, known as refresh tokens.

MCP SEP-2207 (OIDC-Flavored Refresh Token Guidance, created 2026-02-04, Final) deliberately leaves that rule out. Providing guidance for Authorization Servers was one of the alternatives it rejected. It relies on the OAuth and OpenID Connect (OIDC) specs for that guidance because it can vary.

The requirement lists in the SEP cover MCP Clients and MCP Servers. Aiko should take issuance rules from the OAuth and OIDC specs and from her own policies. Her Authorization Server retains discretion even when a client advertises `refresh_token` in `grant_types` or requests `offline_access`. The SEP records the design as accepted, and later changes appear in the current MCP specification.